**Giving each agent on a team only its own tools**

A sales proposal needs web research, file reading and rules-based pricing. In Claude Managed Agents, a coordinator can run a researcher, a librarian and a pricer for those jobs, with tools scoped per role, and can consult an advisor entry before it writes. The relevant pieces are the `multiagent` field and two event types, `thread_created` and `thread_message_received`. This team is built in the Claude Cookbook's May 2026 recipe "Multiagent: coordinate a specialist team".